**Claude Cowork: plan and connection requirements**

Claude Cowork brings the agentic capabilities of Claude Code to knowledge work beyond coding, and it has two baseline requirements. The first is a paid Claude subscription: Cowork is offered only on the Pro, Max, Ultra, Team, and Enterprise plans. The second is an active internet connection, which is required throughout the session rather than only at the moment the task is started.